**`dpkg-query` and the other checks after an offline Claude Desktop install**

`dpkg-query -W claude-desktop` shows the installed version of Claude Desktop on third-party (3P) on Linux, and after an offline install that version ends in `+offline`. Run it together with a check for the files from `bubblewrap` and `socat`, which the sandbox in Code sessions uses:

```bash
dpkg-query -W claude-desktop
ls /usr/bin/bwrap /usr/bin/socat
```

Next, open Claude Desktop and start a Code session and a task. If the app reports missing or damaged files or a download error, repair the package.